A weather-data vendor is adding a tool to the agent that compiles regional forecasts summaries. The engineer on duty didn't build its delegation setup and is tempted to paste the old settings into the request as a precaution.

No pasting is needed. In Claude Managed Agents (beta), delegation and dynamic workflows are configured in an agent's `multiagent` block, and an `agents.update()` that leaves `multiagent` out keeps all of it. The engineer can send only the change to `tools`.

Including the block carries more risk than omitting it. Once `multiagent` is in the request, the update rules apply: `null` resets a key and everything inside it, a `predefined_agents` list replaces the stored one, and a different block type replaces the whole block. One separate condition concerns tool names: an agent with a custom tool named `ant__...` accepts only an update that sends `tools` with no `ant__` name.